**Q: My Trello Inbox is a pile of unsorted stuff. A coworker said Claude can triage it for me through the Trello connector. True?**

Your coworker is right. Cleaning up and triaging to-dos automatically is one of the uses that Trello's Claude marketplace listing gives for the connector, and its example prompt deals with the Inbox directly:

"Move everything in my Trello Inbox onto boards."

That request asks Claude to take all the items in your Trello Inbox and place them on boards, rather than having you move each one yourself. The connector's tool list includes two tools named for the Inbox, `trelloReadInbox` and `trelloWriteInbox`, along with read and write tools for boards, lists and cards.